**Uninstalling the Claude Tag app**

Uninstalling the app is the most complete way to stop Claude Tag from responding. It removes Claude from the Slack workspace and deletes the workspace's Claude data the same way disconnecting the workspace does. Enterprise Grid is an exception. If the Grid is connected to Claude and an org-wide installation also includes that workspace, Claude keeps working there after the workspace's own installation is uninstalled, and the data might not be deleted.